**The memory safety check in Claude Desktop's Claude tab**

An automatic safety check of memory was added in Claude Desktop v20.12914.0 (2026-12-31) for third-party (3P) deployments. It examined what Claude saved to memory in the Claude tab, and anything that failed was not saved. Each save was checked up to twice, which used tokens of one of the organization's most capable models. Where `skillScanningEnabled` was `true`, a memory that couldn't be checked was not saved either.